Stopping everything in a Claude Managed Agents (beta) session in the middle of an advisor consultation costs the pending advice. Picture an agent that has asked its advisor model to review its work before finishing, and a user who presses stop at that moment. If the client responds with a session-level `user.interrupt`, one that carries no `session_thread_id`, all threads halt, the primary thread among them. The thread running the consultation ends without handing any guidance to the agent.